Two colleagues are each about to submit a first pull request to Model Context Protocol (MCP), and neither knows how to word the note about AI help. Amara let an agent write most of her change. Jonas only asked a chatbot to explain unfamiliar files and then wrote everything himself.

The MCP AI Contribution Policy, which requires contributors to disclose AI assistance and its extent, gives a sample wording for each kind of case. The short one suits Amara if her agent was Claude Code:

> This PR was written primarily by Claude Code.

The more detailed one matches Jonas if his chatbot was ChatGPT:

> I consulted ChatGPT to understand the codebase but the solution was fully authored manually by myself.

Both samples name the tool and show how much it did. The second also shows a disclosure for AI help that went into understanding the code and produced none of it.